**Q: I'd like Claude Code to compact only when I tell it to. Can I stop it doing so by itself but keep the slash command?**

Set `DISABLE_AUTO_COMPACT` to `1`. That turns off automatic compaction together with idle compaction, while the manual `/compact` command stays available. It's intended for your situation: explicit control over when compaction happens.

```bash
export DISABLE_AUTO_COMPACT=1
claude
```

The variable overrides the `autoCompactEnabled` setting, so automatic compaction stays off even if a settings file enables it there. That precedence is worth remembering if `autoCompactEnabled` ever appears to be ignored.

Take care with the similarly named `DISABLE_COMPACT`. That one disables all compaction, `/compact` included, which would take away the command you want to keep.